A children's-story generator writes long outputs, and some eval attempts were cut off mid-tale while others failed completely. The developer worries that these count as zeros and drag the average down.

They do not count at all in a hillclimb eval report. Each `Variant` in `state.json` (schema `hillclimb/v2`) may carry an `errors` object that tallies failed attempts from `errors.jsonl` plus rows marked `status:truncated`:

```ts
errors?: { total: number, by_class: { [cls]: number }, truncated: number }
```

The `by_class` map holds a count for each error class. The report shows these attempts as a "WARNING N not scored" badge and never includes them in the means. A variant's average therefore reflects only its scored attempts, so the developer should read the badge alongside the score when comparing prompts.